**Why an `Authorization` header may never reach the gateway**

Claude Code strips the `Authorization` header meant for an LLM gateway (your organization's proxy) in front of Amazon Bedrock, Google Cloud's Agent Platform, or Claude Platform on AWS if the provider's skip-auth variable is missing. This holds whether the header came from `ANTHROPIC_AUTH_TOKEN`, from `ANTHROPIC_CUSTOM_HEADERS`, or from an `apiKeyHelper` credential command. The skip-auth variable, for instance `CLAUDE_CODE_SKIP_VERTEX_AUTH=1`, turns off signing with the cloud provider's credentials and must stay set. With it in place, use `ANTHROPIC_CUSTOM_HEADERS` for a different scheme or header, or supply a token sent as `Authorization: Bearer` through `ANTHROPIC_AUTH_TOKEN`.